**Q: How many forecast years in the dcf-model skill?**

It depends on the kind of company being valued. Anthropic's dcf-model skill, which sits in the model-builder plugin of the anthropics/financial-services repository and guides Claude in building discounted cash flow (DCF) models, gives three choices for the projection period. Five years is the standard for most analyses. High-growth companies with a longer runway get 7-10 years. Mature, stable businesses can be modeled over 3 years. The projection period is the stretch of years whose cash flows are forecast one by one, before the terminal value is calculated from the final year.